Members of an online book club join through a Windows app written by one of their volunteers, Hana. An ordinary attendee, who is not running the meeting, would like a way to ask the organizer to switch the AI features on or off without typing it in chat.

The Zoom Meeting SDK for Windows has request methods for non-host users on `IMeetingAICompanionController`, which holds the global AI Companion controls. As the partner-built Zoom plugin in Anthropic's knowledge-work-plugins repository shows, each request is paired with its own check:

```cpp
// For non-host users
if (aiCtrl->CanRequestTurnoffAllAICompanions()) {
    aiCtrl->RequestTurnoffAllAICompanions();
}

if (aiCtrl->CanRequestTurnOnAllAICompanions()) {
    aiCtrl->RequestTurnOnAllAICompanions();
}
```

These calls ask the host to toggle all the features. Hana attaches the first pair to an off button and the second to an on button, each run only when its `CanRequest` check returns true.